**`chatAdvancedFileAnalysisEnabled` under Unified Claude (Claude Desktop on 3P)**

`chatAdvancedFileAnalysisEnabled` set to `false` doesn't keep advanced file analysis off when Unified Claude is on. Unified Claude, on by default in current versions of Claude Desktop, turns on advanced file analysis (running code against files in Chat) on any third-party (3P) device that can run Claude's virtual machine. The feature uses the same shell tool as a task's sandbox, so adding `"Bash"` to `disabledBuiltinTools` disables it. That entry also stops Claude from running commands with its shell tool in tasks and Code sessions.